`.opus5_5` and the other compiled-in `ClaudeModel` constants come with the right capabilities already set. In Claude for Foundation Models, the beta Swift package for Apple's Foundation Models framework, capabilities state whether a model accepts sampling parameters, effort levels, adaptive thinking, structured output and image input. The package reads them to determine which request fields to send, which matters because a field that the model rejects causes a hard error.

```swift
ClaudeLanguageModel(name: .opus5_5, auth: .appAttest(clientID: "clid_..."))
```